A developer at a robotics company maintains an in-house configuration language and assumes no AI model could write it, since nothing about it exists online. Matillion started from the same assumption. Its Data Pipeline Language (DPL) is a proprietary, YAML-based language designed to be human-readable, and Matillion initially believed LLMs could not understand a language with no public training data. According to Anthropic's case study, Matillion found that DPL was also machine-readable. In Matillion's testing, Claude understood DPL immediately with no training required, respected instructions and consistently generated valid pipeline definitions. The case study names no Claude version for this result. It marks the discovery as the start of the work on Maia, Matillion's AI assistant.